**Limiting an agent's web access when you host the sandbox**

Firewall rules around a self-hosted Claude Managed Agents (beta) sandbox govern the egress of bash and code running in your container, but they do not limit which sites the agent searches or fetches with its web tools. Those two tools, `web_search` and `web_fetch`, run server-side at Anthropic in `self_hosted` environments just as in `cloud` ones. The controls that apply are in the agent toolset: disable the tools, or set `allowed_domains` / `blocked_domains` per tool.